# Worked Example: Three Questions for a Trained MultiVI Model

Suppose a researcher has trained MultiVI, a deep generative model for RNA-seq and ATAC-seq measured in the same cells, following the MultiVI reference in the scvi-tools skill of Anthropic's bio-research plugin. The trained model is `model`, and the data sits in a MuData object, `mdata`.

**How do the cells group when RNA and ATAC are considered together?** The researcher pulls the latent representation, the model's joint description of each cell, and saves it in `mdata.obsm["X_MultiVI"]`. Scanpy (`sc`) builds neighbors from that representation, computes a UMAP and assigns Leiden clusters.

```python
latent = model.get_latent_representation()
mdata.obsm["X_MultiVI"] = latent

sc.pp.neighbors(mdata, use_rep="X_MultiVI")
sc.tl.umap(mdata)
sc.tl.leiden(mdata, resolution=1.0)

sc.pl.umap(mdata, color=['leiden', 'batch'], ncols=2)
```

**What separates cluster 0 from cluster 1?** The same model answers in both modalities. Differential expression covers RNA, and differential accessibility covers ATAC. Each call groups cells by the `leiden` labels.

```python
de_results = model.differential_expression(
    groupby="leiden",
    group1="0",
    group2="1"
)

da_results = model.differential_accessibility(
    groupby="leiden",
    group1="0",
    group2="1"
)
```

**What would the unmeasured modality look like?** Where some cells have only one kind of data, the researcher can impute, or estimate, the other. For cells with ATAC alone, `get_normalized_expression` with `modality="rna"` supplies RNA expression, a step the reference calls useful when integrating with ATAC-only datasets. For cells with RNA alone, `get_accessibility_estimates` supplies accessibility.

```python
imputed_rna = model.get_normalized_expression(
    modality="rna"
)
imputed_atac = model.get_accessibility_estimates()
```